A solo developer runs a garden-planning app whose plant-database MCP server reaches Claude through a tunnel he provisioned by hand. He wants a new tunnel token, but his `docker-compose.yaml` contains no `setup` service to run.

MCP tunnels on Claude Platform are in research preview, and a Docker Compose deployment without programmatic access rotates its token through the Claude Console. The procedure has three steps:

1. Click **Rotate token** on the tunnel detail page.
2. Update the `TUNNEL_TOKEN` environment variable on each host.
3. Restart cloudflared, the container that reads that token.

From inside `mcp-tunnel/` on every host, he runs:

```bash
export TUNNEL_TOKEN='eyJ...'
docker compose up -d cloudflared
```

The previous token becomes invalid the moment he clicks the button, so he updates each host promptly afterward.